Can a Claude Enterprise organization sign out a member who is primary owner somewhere else? Yes, since only the person's role in the organization doing the sign-out is considered. That organization's own primary owner is the sole exception; owners, `membership_admin` members, and people whose custom roles permit managing owners can all be signed out. Owners and the primary owner can do it with **Sign out everywhere** on the Members page. Programmatically, the beta Admin API call `POST /v1/organizations/users/{user_id}/sign_out` does it, given an Enterprise Admin API key with the `write:members` scope.